# Design Note: Layers of Access Control in the HealthEx Integration with Claude

The HealthEx connector gives Claude Pro, Max, and Ultra users in the United States a way to discuss their own health records with Claude. Several separate controls narrow what data can move.

**Identity comes first.** HealthEx relies on CLEAR, an identity verification service, to confirm that the person requesting records is their owner. Verification and explicit, revocable consent are both prerequisites for retrieving any clinical record. The biometric data and ID details used in that check are not shared with Claude.

**HealthEx limits retrieval.** Its access model is privacy-first and minimum-necessary. Explicit consent scoped to the task governs every access, and data is fetched only when it is requested. Permissions stay in the user's hands, and they can be viewed, limited, or revoked at any time.

**Claude connects only by choice.** There is no link to HealthEx until the user explicitly enables the integration.

**Each question pulls a narrow slice.** For a health-related question, Claude retrieves just the data needed to answer it. The complete record stays untouched unless it is relevant to what was asked.

**Other connectors are gated.** A conversation can involve more than one integration, which creates a path for sensitive data to be shared by accident. To guard against this, the user has to consent to each integration in conversations where HealthEx data is being discussed.

Anthropic's Consumer Health Data Privacy Policy sets out how this information is collected, used, and protected.